`ANTHROPIC_FEDERATION_RULE_ID`, `ANTHROPIC_ORGANIZATION_ID` and an identity token variable are the three settings that the Anthropic SDK needs from the environment to run a Workload Identity Federation exchange. The token variable may be either `ANTHROPIC_IDENTITY_TOKEN` or `ANTHROPIC_IDENTITY_TOKEN_FILE`. If any of the three is unset while no profile is active, the SDK reports missing credentials and does not exchange. Setting all three fixes this, and so does configuring a profile.